**Q: We're mostly Go with some Python. Does Claude Code have language server support for those, or only TypeScript? And does the plugin include everything?**

It covers more than TypeScript. The official Claude Code plugin marketplace offers code intelligence plugins for Go, Python, TypeScript, Rust, and other common languages. A code intelligence plugin links Claude to a language server so it can jump to definitions, find references, and surface type errors instead of scanning files.

The plugin alone is not enough, though. Each one depends on the language server binary for its language, and that binary has to be on every developer's machine. For your team, anyone using the Go plugin needs the Go language server, and anyone using the Python plugin needs the Python one.